To draft minutes that match a company's own practice, Claude needs to know the format (long-form narrative, action minutes or hybrid), the template taken from seed documents with its structure, resolution language and header format, who sits on the board and its committees, and how written consents are used and limited. All of it is kept under `## Board & Secretary` in `~/.claude/plugins/config/claude-for-legal/corporate-legal/CLAUDE.md`, which is where the board-minutes skill of Anthropic's corporate-legal plugin tells Claude to load its context.